**Q: How do I get Claude to answer me in a Slack channel? And does only an admin get to set that up?**

With Claude Tag, which puts Claude in your team's Slack workspace as a member, two things have to happen. First, Claude must be added to the channel, and that step is not limited to admins: you, a teammate or an admin can do it. Second, you tag Claude in a message in that channel. Claude then replies in the thread of that message. If you added Claude, tagged it and got no reply, ask whoever manages Claude Tag for the channel to turn Claude on for it, and tag it again afterward.